The Zoom Video SDK UI Toolkit is a prebuilt web video interface that, according to the ui-toolkit skill in the partner-built Zoom plugin for Claude, wraps the Zoom Video SDK internally. The skill describes its session lifecycle as a four-stage flow: Join → Active → Leave/Close → Destroy. A session is joined, stays active, is then left or closed, and finally the toolkit is destroyed.